A shell script that Mei-Ling wrote for nightly cleanup launches Claude Code with both `--bg` and `-p`. After an update it stopped with an error, and she suspected that her sign-in had lapsed.

The flag pair is the cause. In Claude Code v2.1.198, combining `claude --bg` with `-p` or its long form `--print` began being rejected with an error. Her script has to use one or the other, and `--bg` is the one for a background session.

Should she really need to sign in, she can do it from agent view, the research-preview screen for background sessions opened with `claude agents`. The same v2.1.198 release made `/login` run in agent view, where it opens the sign-in dialog.